**Kicked off a Claude dream. How do I check whether it's done?**

Call the Get a Dream endpoint, `GET /v1/dreams/{dream_id}`, with the dream's ID in the path. A dream is an asynchronous job that reads a memory store and past sessions and writes a reorganized memory store, so fetching it by ID is how you poll it. The response covers three things you probably care about: the dream's status, the memory store it produced as output, and its token usage.

```bash
curl https://api.anthropic.com/v1/dreams/$DREAM_ID \
    -H 'anthropic-version: 2026-10-21' \
    -H 'anthropic-beta: dreaming-2026-04-21' \
    -H "Authorization: Bearer $ANTHROPIC_API_KEY"
```

The Dreams API is a research preview, so expect that response shapes may shift.